**Queued corrections with `Enter` in Claude Code**

Typing a correction and pressing `Enter` while Claude is working steers Claude Code without stopping it. The message shows as queued in the conversation. If Claude is running tool calls, it reads the message as soon as those calls finish, within the same turn, and adjusts before its next step. This differs from pressing `Esc`, which stops Claude immediately and cancels the running tool call.